A CI log shows a plugin failure for something called `inline[0]`, and Gabriel, the build engineer, has no plugin by that name. His TypeScript Agent SDK job passes several relative directories in the `plugins` option.

That value is a positional tag. When a directory or archive from the `plugins` option itself fails to load, for example because the path doesn't exist or the manifest is invalid, the entry in `plugin_errors` on `SDKSystemMessage` (the initialization message) carries such a tag in its `plugin` field instead of a plugin name. Gabriel should match the entry to his option by its `path` field:

```typescript
for (const err of message.plugin_errors ?? []) {
  if (err.path) console.error(`Could not load ${err.path}: ${err.message}`);
}
```

`path` is present only in this case. It is absolute, with a relative path from `plugins` resolved against the `cwd` option. `SDKSystemMessage` declares `plugin_errors` in Agent SDK v0.3.283 or later.